**Review notes: a custom Claude skill before publication**

These comments come from a colleague's review of a custom skill, meaning a workflow that a user writes and uploads so Claude can apply it. The author is on a Team plan and wants to publish the skill to the organization.

**Comment 1: the description is too vague.** The draft reads:

> Useful for reports.

Claude relies on a skill's description to know when to invoke the skill, so the wording should be clear and specific. A stronger version:

> Use when writing the monthly marketing report from campaign results, following the team's standard report outline.

The rewrite names the task and the input. An unclear description is also one of the things to check when Claude isn't using a skill.

**Comment 2: one prompt is too little testing.** The author ran a single request after uploading. Anthropic's recommended practice is to try an uploaded skill with a few different prompts to make sure it works as expected. Suitable candidates include "Write this month's marketing report," "Turn these campaign results into our monthly report," and an explicit request such as "Use my marketing report skill on this data." The skill has to be toggled on in the skills list, since disabled skills aren't available to Claude.

**Comment 3: the missing "Publish to org" button.** The author reports that the button isn't visible. Two explanations apply: the organization's Publishing setting may be turned off, or the skill may not be one that the user created. The author wrote this skill personally, which rules out the second explanation. The next step is to check with the organization owner.